"Until the spring migration, export playlists as CSV" still sits near the top of the instructions a community radio station wrote for Claude. The migration finished long ago, and playlists now go out as JSON.

Those instructions are an Agent Skill, and Anthropic's pre-sharing checklist addresses this kind of line. A Skill should contain no time-sensitive information. The one exception is material placed in an "old patterns" section. A dated sentence in the main flow of `SKILL.md` reads as current guidance after it has stopped being true.

The station's developer has two options. She can delete the CSV sentence, or she can keep it apart for the archive work that still involves old files:

```markdown
## Playlist export
Export playlists as JSON.

## Old patterns
Archived playlists were exported as CSV.
```

Either way, the main instructions describe the current method without depending on a date.